After twenty years designing bridges, a structural engineer is moving into research and wants to think hard about which question to pursue. She has heard colleagues mention a Claude tool for choosing research projects, but she assumes it is meant for young biologists, partly because the Claude Code install command mentions `life-sciences`.

The tool is the Scientific Problem Selection skill, and she is within its intended audience. It is designed for scientists and engineers at any career stage and in any domain of research who want to deliberate carefully on selecting and refining a scientific problem. Neither her seniority nor her field excludes her, and a first-year student in astronomy would qualify equally. To begin in Claude.ai, she downloads the scientific-problem-selection ZIP file, opens skills in Claude, selects Add, chooses the upload option, and picks the file.